The ci-review skill of the Claude Security plugin for Claude Code uses git only to read and writes nothing through it. Git commands are typed plainly from the repository root, with no `-C` and no variables set in front. The skill gives two reasons: the GitHub Action job's environment already carries git's settings, and Claude Code may refuse any other spelling. Files are listed with the first command below, and a file at a revision is read with the second, not with `ls-tree`.

```
git ls-files
git show <rev>:<path>
```